The weekly summary that a support manager named Dana relies on came out empty this morning. The automation behind it lives on Tines 3B, the colleague who built it is away, and she wants to find out what happened.

Running and debugging is one of the key capabilities of the Tines 3B connector for Claude. Through it, Claude can trigger workflows and inspect their runs, executions, outputs, and logs. The connector's tools include `execute`, `get_execution`, and `get_execution_logs`. Dana signs in with her own 3B account, so Claude works with her permissions in the spaces she can access. She can then ask Claude to look at the workflow's runs, read the outputs and logs of the execution that went wrong, and trigger the workflow again, all in the same conversation.